Amara runs a research agent that asks Claude to condense its history on a timer. Sometimes the timer fires in the middle of a reply, sometimes before any chat has happened, and those calls end in HTTP 400.

These are compaction requests to the Claude API's Messages API (`POST /v1/messages`), and `error.details.error_code` tells her which condition stopped them. `compaction_incomplete_turn` means the request ends on an `assistant` turn that is not finished. `compaction_nothing_to_summarize` means `messages` holds no `user` or `assistant` content to summarize or adopt. A third code, `compaction_too_many_tool_references`, means the conversation references more distinct tools than a `compaction` block can record.

The first two codes match Amara's timer problem. Her agent should request compaction only when the history has content and does not end on an unfinished `assistant` turn.